Three workers in an airline catering planner each fetch one kitchen's stock level, and each is designed to report back to Claude separately the moment it finishes.

Programmatic tool calling on the Claude API expects the results together. In this feature, Claude Opus 5.6 calls your tools from code in a code execution container (`code_execution_20260120` or later), and a paused response can list more than one pending `tool_use` block. Gather the workers' output and send a single user message with one `tool_result` per pending call, each `tool_use_id` matching its block's `id`. Include the full history, the `container` ID and the original `tools` array.

If the next response pauses again, do the same thing for its new calls, as many times as needed. Limit how long you wait for workers: a pending call raises a `TimeoutError` inside Claude's code after about 4 minutes.